# Architecture checklist: what to confirm before relying on the Claude Platform IP allowlist

IP allowlisting admits covered requests only from ranges your organization trusts, so a leaked API key is much harder to exploit, data leaks can be prevented, and charges for abuse become less likely. Work through these items for each service that calls Claude.

1. **Which platform serves the call?** The allowlist has no effect on Claude in Amazon Bedrock, Claude Platform on AWS, Claude Models on Google Cloud, or Claude in Microsoft Foundry. Mark services on those four as unprotected by it.

2. **Which endpoint does it call?** Covered Claude API endpoints are Messages, Message Batches, Token counting, Models, Files, and Skills. Covered Claude Managed Agents endpoints are Agents, Sessions, Environments, Vaults, and Memory stores. Requests count whether they carry an API key or a Workload Identity Federation token.

3. **Does the design expect the list to confine a running agent?** It won't. Only requests to the Claude Managed Agents endpoints are checked; the agents, and any networking inside the Claude Managed Agents runtime, fall outside it.

4. **How long does the credential live?** An allowlist controls where a key works and leaves its lifetime untouched. Give keys a short expiration, or adopt Workload Identity Federation, which replaces keys with short-lived tokens. Either is safer than allowlisting alone.

5. **Can the design tolerate change?** The feature is in beta under your agreement with Anthropic (such as the Commercial Terms of Service and the Service Specific Terms), and its settings and behavior can change during that period.